For coding and agentic work on Claude Opus 4.7 or Claude Opus 4.8, `xhigh` is the suggested initial effort level, whereas on Claude Opus 5 the suggestion is `high`, which is that model's default. These values go in `output_config.effort`, and they are starting points chosen per target model. A developer upgrading a codebase receives such a recommendation from `/claude-api migrate`, a subcommand of the `claude-api` skill.